# Glossary for Claude Tag Bundle credentials

**Claude Tag API.** A beta interface, with the header `experimental-claude-tag-2026-10-21`, that is open only to Claude Enterprise organizations.

**Enterprise Admin API key.** The key that authenticates calls to manage credentials. It's kept in `ANTHROPIC_API_KEY`.

**`read:claude_tag` and `write:claude_tag`.** The scopes on that key. The first is needed to read, and the second to make changes.

**Bundle.** A Claude Tag object, identified by a `capp_` ID, that can hold credentials for outside services.

**Attachment.** The link between a Bundle and a Slack channel or workspace. Attach the Bundle everywhere that Claude should use its credentials.

**Bundle credential.** What lets Claude work from Slack with a service, a billing API for instance, that accepts an API key, a password or a private key.

**`gcp_service_account_key`.** The credential type to choose when the secret is the key file of a Google Cloud service account.

**`oauth2_jwt_bearer`.** The credential type for a private key used in the OAuth 2.0 JSON Web Token (JWT) bearer flow.

**Allowed host.** The alternative for a service that asks for no credential: allow its host instead of creating one. GitHub is also handled without a Bundle credential, by adding repositories to the Bundle.

**Read-only credential.** A credential that the Claude Tag API can neither update nor delete, such as one of a type that the API can't add. It's marked by `read_only` set to `true`. The field is spelled `readOnly` in Java and PHP, and `ReadOnly` in C# and Go. A Bundle's list includes credentials that people added outside the API, such as in claude.ai.